Before a quarterly meeting, the owner of a plumbing supply wholesaler asks his outside accountant three questions: did the business make money, what does it own and owe, and which invoices and bills are overdue? The accountant would like to pull those answers while working in Claude.

The Intuit Accountant Suite plugin for Claude can run reports that fit each question. Its marketplace listing gives as examples the P&L, the balance sheet, and A/R and A/P aging. A P&L, or profit and loss statement, shows income and expenses. A balance sheet shows assets, liabilities and equity. A/R aging sorts accounts receivable, the money customers owe, by how long it has been outstanding, and A/P aging does the same for accounts payable, the money owed to suppliers. Since the plugin brings client books into Claude, the accountant can run these reports for the wholesaler there.